**How to handle three Claude Tag admin tasks after the October 6 and 7, 2026 releases**

Claude Tag is Claude working in Slack, configured through Claude Tag admin settings. The Claude Code 2.1.292 and 2.1.293 releases changed several of its controls.

**Change a spend limit**

1. Open Claude Tag's spend limits page in admin settings.
2. Type the new amount in the organization-wide box or the default box.
3. Press Save or Enter.

The third step is required. The 2.1.292 release (October 6, 2026) made those two boxes save only on Save or Enter, and clicking away stopped storing the value.

**Add more channel rules**

The 2.1.293 release (October 7, 2026) raised the limit on channel rules from 20 to 50. The higher limit covered each workspace and also the organization-wide Slack page, so an admin who had run out at 20 gained room for 30 more.

**Find out why Claude ignores a channel**

Post this in the channel:

```
@Claude !status
```

As improved in 2.1.292, the reply says when Claude has stopped reading untagged messages (those that do not mention it), gives the reason, and notes that an @-mention starts it reading again.

Silence on arrival in an announcement channel has a different cause. In such channels only admins can post, and the 2.1.293 release changed Claude in Slack to join them without posting its intro.